Whatever an administrator sees on the Rate limits page of the Claude Console, at `platform.claude.com/spending/rate-limits`, a program can retrieve too, for the organization as well as for its workspaces. A program can also change the workspace level by setting a workspace's limits or clearing them, which lets a provisioning script replace manual Console work. Both abilities, reading at two levels and writing at the workspace level, come from the Rate Limits API. It is one part of the Claude Admin API, so the script authenticates with Admin API credentials.